The scvi-tools troubleshooting guide in Anthropic's bio-research plugin gave a list of recommended package versions, dated as of late 2024. Each entry is a minimum, written with `>=`, and the list covers scvi-tools together with scanpy, anndata and torch:

```
scvi-tools>=1.0.0
scanpy>=1.9.0
anndata>=0.9.0
torch>=2.0.0
```

In words, the guide recommended scvi-tools 1.0.0 or later, scanpy 1.9.0 or later, anndata 0.9.0 or later and torch 2.0.0 or later at that time.